**Why COOP/COEP headers matter for Zoom HD video in the browser**

Enabling COOP/COEP headers is the step that the Zoom plugin for Claude points to when a prerequisite for HD video is missing from the page. An app using the Zoom Video SDK for Web can detect the gap with one line:

```javascript
// Check SharedArrayBuffer (required for HD)
const sabAvailable = typeof SharedArrayBuffer === 'function';
```

A false `sabAvailable` means the headers need to be turned on, because HD in this SDK depends on SharedArrayBuffer.